**Q: What do I need in place before building with the Zoom Meeting SDK for Web?**

The `zoom-meeting-sdk-web` skill in the partner-built Zoom plugin names four prerequisites. You need a Zoom app with Meeting SDK credentials from the Zoom Marketplace at marketplace.zoom.us, along with the SDK Key (Client ID) and Secret. A modern browser is also required, meaning Chrome, Firefox, Safari or Edge. Finally, your project needs a backend auth endpoint that generates the signature. For help with that authentication step, the skill points to the `zoom-oauth` skill, which covers JWT/signature generation.